The email-sequence skill in Anthropic's Marketing plugin offers an upgrade/upsell template of 3-5 emails over 2-3 weeks: a usage milestone or success celebration, a feature gap or limitation the user is hitting, upgrade benefits with proof, a limited-time incentive, and a direct comparison of plans. Its educational drip template is 5-8 emails over 4-6 weeks: an introduction covering what recipients will learn, foundational, intermediate and advanced lessons, a practical application or exercise, a resource roundup, and graduation with next steps.